# Design note: tools for a repository maintenance assistant

**Goal.** We are building an assistant on the Claude API that fixes bugs in our code, runs shell commands against it, recalls project notes in later conversations, and sometimes analyzes exported data.

**Shell and file edits.** We will use the bash tool, which runs shell commands in a persistent session that maintains state, and the text editor tool, which views and modifies text files to debug, fix and improve code. Both are Anthropic-schema client tools. That label divides the work: Anthropic publishes the schema and trains Claude on it, so we do not design the input format, while execution stays with us. When Claude returns a `tool_use` block requesting an action, our application performs it and replies with a `tool_result` block.

**Notes across conversations.** The memory tool fits here. It belongs to the same client group, alongside bash, text editor, computer use and browser use, and it lets Claude store and retrieve information across conversations in files that we control. We need to write a handler for it as well.

**Data analysis.** The code execution tool runs Python and Bash code in a sandboxed container to analyze data and generate files. It is a server tool, so it runs on Anthropic's infrastructure with no handler code on our side. Although it also runs Bash, it differs from the bash tool in location: bash tool commands run in our application, and code execution runs on Anthropic's side.

**Alternative considered.** Claude Managed Agents offers a built-in toolset that Claude uses autonomously within a session. It has its own way of adding custom tools, covered on its Tools page, which we would need to read before choosing that route.